What happens when Claude, working in Claude Tag, sends a request that no host rule or credential matches? It depends on whether a domain entry names that host. If one does and allows only certain methods (as allow entries do by default) or paths, Claude Tag's network layer, Agent Proxy, refuses the request. Otherwise the decision falls to the network access setting of the channel's environment, meaning Claude's sandbox. Domain entries are managed through the beta Claude Tag API, available to Claude Enterprise organizations only.